An auto-repair shop's booking bot changes its rules mid-chat by appending `role: "system"` messages, for example to switch to weekend pricing. Overflow traffic goes to Claude Sonnet 5, which doesn't accept such messages, so the developer plans to delete them from the saved conversation.

Deleting them permanently is the wrong move. The Claude API route works when the messages are filtered out of that one model's requests, and any instructions and tools still in force go into its top-level `system` and `tools`. In Python:

```python
messages = [m for m in history if m["role"] != "system"]
```

The stored `history` keeps every system message. When a later turn goes to a model that accepts mid-conversation system messages, the bot sends the full history again, thinking blocks included. This filter is the only difference in `messages` that a multi-model route should have.